**There's a red line in Claude Code saying "Not published: Claude sent the same content again after a newer version of the artifact turned it away." Did that overwrite anything?**

No. That red line under an Artifact call means Claude Code stopped a repeated publish. The artifact wasn't updated, and nothing was written to the file Claude publishes from.

A second wording means the same thing: `Not published: Claude sent its changes again over the same file after a newer version of the artifact turned them away.` Both follow an earlier publish in the session that was turned away because the artifact had a newer version. You need to act only if Claude stops without publishing, and the ending of the line says what Claude has to do next.